# How to register a gateway for Claude Tag Federated agent access

A gateway is a host that receives Claude's requests along with an identity token. Follow these steps in the console.

1. **Confirm you have a free slot.** An organization can register 5 addresses, and gateways share that count with authorization-server audience addresses.

2. **Prepare the address.** It must be an HTTPS host name and nothing more: leave off any path, port, query or trailing slash. The name needs a domain, as in `gateway.example.com`, may contain only letters, numbers, hyphens and dots, and can be up to 253 characters long (current behavior, may change). The console turns away IP addresses, private-network names, Anthropic-owned hosts and hosts that cloud providers use for token exchange, and it tells you why.

3. **Run the connection check.** The check works only against an HTTPS host with no path. Your gateway receives two `POST` requests, each carrying a test token and an empty body. Redirects aren't followed, and a host name that resolves to a private address is refused. Allow up to a minute. If you run the check many times in quick succession, the console refuses and says how long to wait.

4. **Move on to the bundle step.** A bundle is what makes the connection available to channels.

The connection's **Allowed websites** value is the gateway's host exactly. Claude sends the token to that host alone, and you can't broaden the value or add a wildcard.

If you enter an address your organization has already registered, the check runs again unless you skip it. The stored result stays as it was, the flow continues to the bundle step, and the run counts toward the check limit.